"I learn faster when someone asks me questions," says a Python developer whose next project is an agent that sorts donated items for a charity shop. She has never built a hosted agent and doesn't know which pieces to set up first.

The `claude-api` skill, which ships with Claude Code and requires no installation, has an interview for Claude Managed Agents (beta):

```text
/claude-api managed-agents-onboard
```

It walks her through the mental model of Agent configs versus Sessions: an agent is created once and holds `model`, `system` and `tools`, while a session is created for every run. The interview also templates an agent config, configures environments and tools, and sets up the session loop.

What she ends up with is runnable code in her language. The skill detects the language from project files such as `requirements.txt`, and Claude asks which applies if the project uses several.